Dreams is a Claude Managed Agents feature, and a dream is a job that reorganizes an agent's memory. It takes two inputs: a memory store, which is a collection of text documents that persists across sessions, and transcripts of past sessions. Its output is a new memory store with the content reorganized.